Inscribe is a small financial services company located in North America. It builds AI Risk Agents, AI tools that automate risk work for banks and fintechs, and it powers them with Claude through the Claude Platform. According to Anthropic's customer case study on Inscribe, these agents automate three kinds of work: fraud detection, document verification, and risk analysis.